At a large manufacturer, an architect named Sunita is planning a Claude Code plugin that will connect to outside servers, reuse common code across its parts, and tie into monitoring. The small samples she has seen do not go that far.

The plugin-structure skill's advanced-plugin.md example is the one built for this scale. The skill belongs to the plugin-dev toolkit in anthropics/claude-plugins-official, and its README calls this example an enterprise-grade plugin. It shows six things:

- multi-level organization
- MCP (Model Context Protocol) server integration
- shared libraries
- configuration management
- security automation
- monitoring integration

Sunita's three needs map to MCP server integration, shared libraries and monitoring integration. The file is a complete plugin example, the most elaborate of the three in the skill, alongside minimal-plugin.md and standard-plugin.md.